**Writing the shutdown chapter of a runbook**

A ferry operator's systems engineer documents how to retire each integration. For the one that reads Claude activity, she needs the exact control and its consequences.

The control is the **Compliance API** toggle, the same one used to set up the Compliance API. Her runbook should list four effects:

| Data | While off | Back on |
| --- | --- | --- |
| Activity Feed events | New activity isn't recorded; earlier events aren't deleted | Recording resumes |
| Access Transparency events (enrolled organizations) | Recorded, unreadable | The Activity Feed returns them |
| Local session transcripts (Claude Enterprise) | Content isn't captured | Capture resumes |
| Plugins, connectors, connector requests | `read:compliance_org_data` can't read them through the Admin API | Readable again |

It should also warn that uncaptured activity and transcripts are unrecoverable. A Claude Console organization with Enterprise Frontier Safeguards can't turn the toggle off itself.